A retired encryption key appears in the sample Google-managed data controls response with three values: its External Key ID in `external_key_id` (`ekey_01SDCCSbTxrXDpWc1phhtcfK`), its `region` (`us`), and a timestamp in `expires_at` (`2026-09-29T09:14:03Z`). The list holding it is `retired_keys`, under `cmek`, whose `type` there is `"disabled"`. The storage control has a counterpart: `storage` shows its own `type` and an empty `retired_buckets` list. This response comes from the beta Claude API endpoint Update Google-Managed Data Controls, for Claude on Google Cloud's Agent Platform.